A developer maintains an autocomplete feature for a recipe website and wants every suggestion back as quickly as possible. After pointing it at Claude Fable 5.2 (`claude-fable-5-2`), she searches for a switch that makes the model answer without reasoning first.

Claude Fable 5.2 has no such switch. Its adaptive thinking, in which the model decides for itself how much to think, is always on and can't be disabled. Adaptive is also the model's only thinking mode, so the manual `budget_tokens` approach of extended thinking on earlier models isn't an alternative here.

What she can adjust is depth. The effort parameter steers how much Claude Fable 5.2 thinks, and its default on the Claude API is `high`. Her task is to pick an effort level suited to short suggestions, since removing thinking entirely isn't possible on this model.